While drafting next year's capacity plan, a program manager needs a reference point for how many hours a week a developer might get back from working with an AI coding agent.

A published figure comes from the IDC Business Value Solution Brief for Claude Code, which Anthropic sponsored. According to IDC, software engineering teams using Claude Code reported an average time saving of 46.7% across the four U.S. organizations studied. IDC expressed this as the equivalent of 18.7 hours of capacity per developer in a 40-hour week. In her plan, she should label the number for what it is: an average of what teams at four organizations reported, gathered in interviews in Q1 and early Q2 of 2026, when most were only months into broad production use. Anthropic suggested that readers test the study's assumptions against their own numbers.